Letting a small group try Claude's browser extension before everyone gets it means narrowing both the people and the websites involved. The Team or Enterprise admin first switches the extension on for the organization. A tight allowlist then confines Claude to a set of trusted sites, and the company's IT controls determine which employees may install it. Participants receive the "Use Claude in Chrome safely" article, and access widens gradually as their feedback comes in. That sequence is how a pilot of Claude in Chrome is run.